**Setting up AWS credentials before calling Claude on Bedrock**

Every request that the boto3 Bedrock Runtime client sends from Python to Claude on Amazon Bedrock is signed with AWS credentials, which makes credential setup the step to finish first. Install the AWS CLI, then run `aws configure` or pick another method from the AWS guide to CLI credentials. A developer who skips this step and sends a request anyway will see it halt with `NoCredentialsError`.